**Worked example: from one good CSV to a reusable rubric**

Priya keeps a product price list that her team considers correct, and she wants a Claude Managed Agents session (beta, header `managed-agents-2026-04-01`) to produce files like it. She plans to define an outcome, which is a target result that the agent iterates toward. Every outcome needs a rubric: a markdown document that sets out per-criterion scoring for an automatically provisioned grader. Priya has never written one.

She does not start from a blank page. She gives Claude the existing price list, asks it to analyze what makes the content good, and converts the analysis into criteria. Working from a known-good artifact in this way often gives better results than drafting criteria with no example.

Her first draft includes the line "The data looks good." She removes it, because the grader scores each criterion independently and vague wording makes its evaluations noisy. The replacement, "The CSV contains a price column with numeric values," can be checked directly.

The same rubric will serve many sessions, so she uploads it through the Files API with the Python SDK:

```python
from pathlib import Path

from anthropic import Anthropic

client = Anthropic()

RUBRIC = """# Price List Rubric

## Data
- The CSV contains a price column with numeric values
- Every row has a product name
"""
Path("/tmp/rubric.md").write_text(RUBRIC)

rubric = client.files.upload(file=Path("/tmp/rubric.md"))
print(f"Uploaded rubric: {rubric.id}")
```

Each later `user.define_outcome` event points at the upload with `"rubric": {"type": "file", "file_id": rubric.id}`. Had she needed the rubric only once, she could have skipped the upload and sent the markdown inline as `"rubric": {"type": "text", "content": RUBRIC}`.